**What reminds Claude to save before content is cleared**

Before old tool results disappear from a conversation, Claude needs to write down whatever it will use later. Two mechanisms encourage this when context editing (a beta Claude API feature that clears conversation content) runs alongside memory files. One is an instruction to save progress during the work, which comes from the memory tool. The other is a warning from the API itself, issued when the context nears the threshold at which clearing begins. That API warning is absent on Claude Opus 5.6 and Claude Sonnet 5.6.